**I've always started Claude's reply for it by ending `messages` with a partial assistant turn. Does that trick carry over to Claude Sonnet 5.6?**

It doesn't. That technique is called prefill, and Claude Sonnet 5.6 rejects a prefilled last assistant turn in the Messages API with a 400 error:

```text
This model does not support assistant message prefill. The conversation must end with a user message.
```

Code migrating from Claude Sonnet 4.5, Claude Sonnet 4 or Claude Haiku 4.5 is affected. Look for every request whose final message has the assistant role and rework it to end on a user message. The right substitute depends on the prefill's purpose, for example structured outputs when it was setting the output format.